**Why an Admin API key does not work for federation issuers**

A developer who holds only an Admin API key cannot create, list, get, update or archive federation issuers in the Claude API, because that type of key is not accepted there. None of the five operations is an exception, including the two GET requests that only read data. What the endpoints under `/v1/organizations/federation_issuers` require instead is an OAuth access token, and that token must have the `org:admin` scope.